A team that holds user research and needs it reduced to recurring patterns, a set of user segments and a prioritized list of next steps can use a skill that Anthropic publishes for that purpose. The skill turns research data into themes, insights and recommendations. It is called research-synthesis, it ships in the Design plugin, and its definition sits at `design/skills/research-synthesis/SKILL.md` in the anthropics/knowledge-work-plugins repository on GitHub.